# Lecture notes: what a developer controls in compaction, and what is fixed

Compaction replaces older conversation content with a concise summary. Threshold compaction is the automatic kind, in beta on select models, and its properties divide into those that a developer sets and those that the platform fixes.

## Settings in the Messages API

The first choice is whether compaction runs at all. A developer opts in by sending the beta header `compact-2026-01-12` and adding a `compact_20260112` edit to `context_management.edits`. The second choice is when it runs. The trigger counts input tokens, defaults to 150,000, and cannot go below 50,000.

```python
response = client.beta.messages.create(
    betas=["compact-2026-01-12"],
    model="claude-opus-5-6",
    max_tokens=16000,
    messages=messages,
    context_management={"edits": [{"type": "compact_20260112"}]},
)
```

This Python SDK call uses the default trigger.

## No opt-in for Managed Agents

In Managed Agents the first choice disappears. Compaction is always on there, and it shrinks the session's conversation history so that it fits the context window.

## Fixed limitations

Threshold compaction currently has two limitations:

1. The model named in the request also writes the summary. In the call above, Claude Opus 5.6 is the summarizer, and no option hands that work to a different or cheaper model.
2. Compaction might fail when the request defines `tools`.

## Fixed data handling

Threshold compaction is eligible for zero data retention, although restrictions apply to Covered Models. It is not HIPAA eligible. The results of server-side compaction come back in the API response and make the round trip statelessly through it.